The closing-checklist skill's Mode 4 status report, in Anthropic's claude-for-legal corporate-legal plugin, opens with two elements. The first is a work-product header that differs by the user's role. The second is a notice stating that the report derives from the purchase agreement, diligence findings and internal deal records, and inherits their privilege and confidentiality status. The notice warns that distribution beyond the privilege circle, such as to the counterparty or broader business teams, can waive privilege, and it says: "Confirm the distribution list before sending."